The brand-review skill, part of Anthropic's Marketing plugin, has a tone-by-situation guide with entries for onboarding, bad news and competitive comparisons. Onboarding content should be welcoming, encouraging and clear. Bad news, with a price increase or a deprecation as the skill's examples, should be honest, respectful and solution-oriented. A competitive comparison should be confident but fair, fact-based and not disparaging.